Say an agent in Claude Managed Agents (beta) declares two MCP servers, GitHub and Slack, and their credentials were saved in two different vaults. A session for that agent is not limited to one of them. Vaults are the stores that hold credentials for an agent's declared MCP server URLs, and a session may attach several at creation. In Ruby, their IDs are listed in the `vault_ids:` array of `client.beta.sessions.create`.

```ruby
session = client.beta.sessions.create(
  agent: agent.id,
  environment_id: environment.id,
  async_tools: {type: "enabled"},
  vault_ids: [github_vault.id, slack_vault.id]
)
```